A user-defined tool in the Claude API needs a JSON Schema for its inputs, but some tools arrive with their input format already fixed inside the model. Nothing a developer writes can alter that format, so passing an `input_schema` for such a tool is a mistake. Identifying the tool by `type` and `name` is enough. Two tools that work this way are the Anthropic-defined bash tool and text editor tool, which are called schema-less because the request carries no schema for them.